**Looking for a place to upload training examples**

A greeting-card startup has collected thousands of past verses. Its developer searches the Claude API for a way to upload them and train a custom version of Claude, and finds nothing.

What he is looking for is fine-tuning, the further training of a pretrained language model on additional data. The Claude API does not currently offer it. Anyone interested in exploring the option should ask their Anthropic contact, so that conversation is his next step if custom training remains the goal.

He should also reconsider one assumption. He expected that training would be needed just to get assistant-like behavior, as with a raw model. Claude is not a bare language model: it has already been fine-tuned to be a helpful assistant, and that is the starting point his application builds on.